Claude keeps its access to a retired codebase at a pet-adoption platform, and the maintainers want it moved to the replacement. The Bundle held `acme/api`; that repository became `acme/api-v1`, and a fresh repository took the name `acme/api`.

Update Bundle Repositories in the Claude Tag API (beta, limited to Claude Enterprise organizations) sets a Bundle's write access list, and this switch takes two calls. Sending `["acme/api"]` right away returns `repository_renamed`, with `acme/api` mapped to `acme/api-v1`. Following that mapping and sending `["acme/api-v1"]` changes nothing, which leaves Claude on the retired code.

The first request names both repositories and grants both:

```json
{"repositories": ["acme/api", "acme/api-v1"]}
```

The second request keeps only the repository that took the name:

```json
{"repositories": ["acme/api"]}
```